**Closing stalled TLS handshakes in srt**

By default, Anthropic Sandbox Runtime (srt) gives a tunnel it will terminate 10000 milliseconds from the CONNECT to complete its TLS handshake, then closes it and frees its slot. A silent client meets the same deadline; a tunnel that has already shaken hands does not. The value can be any integer from 100 to 600000. Like the tunnel cap `maxTunnels`, it is read on every CONNECT, so a change through `updateConfig` affects the tunnels that follow. The option is `network.tlsTerminate.handshakeTimeoutMs`.